Telling an agent how far a deploy has gotten, while the deploy is still running, takes a message rather than a partial result. In Claude Managed Agents sessions with async tools, a beta feature, that message goes to the primary thread regardless of whether the primary thread or a subagent issued the call. The reason for this route is a limit on custom tools: a call gets exactly one result, which leaves a running custom tool no way to report progress.